`auto` is the default `tool_choice` type in the Claude API. Adding `disable_parallel_tool_use: true` to it sets an upper limit: each response holds no more than one tool call. It sets no lower limit, so Claude remains free to skip the tools and reply in plain text.

```json
{"type": "auto", "disable_parallel_tool_use": true}
```

Without that flag, parallel tool use stays on and Claude may call several tools in the same response. The object above is the value of `tool_choice`.